A market research agent makes dozens of tool calls before producing its report. Customers watch a spinner for minutes and email support to ask whether it froze. The product team wants to tell them what is going on without displaying Claude's reasoning.

Progress updates on Claude Platform suit this case. A progress update is a short note that Claude writes between tool calls, covering what it has found and what it will do next. During tool use, the app can put these notes in a status line in place of the spinner.

The thinking, which is the work Claude does on a problem apart from its answer, stays hidden throughout. Customers learn where the task stands from brief notes about findings and next steps, and the team doesn't have to surface the reasoning to give them that.